What a vault credential request puts in its `auth` field (C# and Go SDKs: `Auth`) can be the reason the Claude API refuses it. This applies to code running in a cloud sandbox with `limited` networking under the Claude Managed Agents beta. Adding hosts to `allowed_hosts` will not help, and `unrestricted` networking should stay off, so relocate the call. The rejection arrives as a 403 that opens with `Requests sent from a sandbox with restricted network access are not allowed to set`.